A florist with six employees has Gusto connected and wants to know whether Claude can set up this pay run there, or whether she will get a sheet to work from instead.

The payroll-prep skill in Anthropic's Small Business plugin settles this first. Before pulling anything from Gusto, Claude calls `list_payroll_blockers` and translates any blockers into plain English, because they decide whether the run stages in Gusto or ships as a run sheet. It then pulls `list_employees` and `list_pay_schedules`.

Two results mean Gusto is not delivering: either list comes back empty on a company that reports a headcount, or the blockers call errors. If the florist's employee list is empty despite her reported staff of six, Claude stops the Gusto path, says so, and takes the run sheet path as the outcome.